While logging his agent's conversation history, an engineer at a travel booking startup spots two unfamiliar entries that appear whenever his main model asks a stronger model for a plan. He wants to know what they are and whether they stick around.

They come from the Claude API's advisor tool (beta), which lets an executor model, such as `claude-sonnet-4-6`, consult an advisor model, such as `claude-opus-4-7`, mid-generation. When the advisor tool fires, the executor emits a `server_tool_use` block with `name: "advisor"`, followed by an `advisor_tool_result` block in the returned content. Anthropic's May 13, 2026 guide to computer and browser use notes that these blocks live in the `messages` array alongside everything else.

Their persistence matters later: if the advisor is dropped from the `tools` array, the old blocks are orphaned and the next request returns a 400.